**Medallion's domain experts before and after Claude Tag**

Three healthcare companies appear in Anthropic's September 14, 2026 article "How healthcare organizations use Claude Tag": Insight Health, Tennr, and Medallion. Medallion's product automates payer enrollment, licensing, and provider credentialing for healthcare organizations. Its use of Claude Tag, the beta product that brings Claude into Slack as a teammate, changed how engineers get answers about payer rules.

**Who held the answers.** Before, a small group of in-house healthcare domain experts held them. Now Claude Tag answers engineers' payer-rules questions in Slack, and the expertise accumulates in the channel.

**Effect on product work.** Under the earlier arrangement, core product development decisions depended on those few experts, which created an ongoing human bottleneck. Anthropic describes Claude Tag as now sitting in that loop and breaking the knowledge silo.

**When an expert is needed.** The experts remain part of the process. Armaan Sarkar, Medallion's CTO, said of Claude Tag: "When it isn't confident, it tags in the right expert, and their response becomes the basis for future answers on related topics."

**What an expert's reply does.** Historically, the answers lived with the experts themselves. In Sarkar's account of the current setup, a reply that an expert gives after being tagged serves the question at hand and also informs how Claude Tag answers related questions afterward.